**Q: Our customer now holds their own EFS key and bucket. I figured we'd keep sending their Messages API calls through our usual EFS project. Any problem?**

There is a problem with that plan. For Enterprise Frontier Safeguards (EFS, in beta) on Claude Models on Google Cloud (Google managed), an end customer who holds their own key and bucket must not have their requests sent through the project where you saved your bucket. Ask your account team to set up the projects that will send this customer's Messages API requests.

Two conditions apply to those projects: they must have no EFS bucket set, and no other organization can use them for EFS. If either is broken, the requests might fail, or the customer's data might never reach their bucket.